**Q: I committed a plugin at `plugins/deploy-tools` in our marketplace repo. What should its `marketplace.json` entry look like so claude.ai's organization sync accepts it?**

Give it a `name` and a `source` that is a relative path to the folder:

```json
{
  "name": "deploy-tools",
  "source": "./plugins/deploy-tools"
}
```

The entry belongs in `.claude-plugin/marketplace.json`, the file that lists a marketplace's plugins and where each one is located. Keep the `./` at the start of the path: on a Team or Enterprise plan, organization sync accepts relative paths only in that form, and it rejects a plugin listed by bare name under `metadata.pluginRoot`. Referencing an in-repo folder this way is also how you include private plugins without members needing access to a separate source repository.